# Updating the style guide in Claude for Outlook

The style guide in Claude for Outlook describes how a user writes so that drafts match it, and it can be updated in three ways. The user can select "Learn my writing style" again, edit the guide in Settings, or tell Claude in chat how drafts should sound. Claude presents its change to the guide in a card and saves it only if the user allows it. Such changes are suggested while "Let Claude suggest improvements" is on under Instructions in Settings. The add-in covers Pro, Max, Team, and Enterprise plans and third-party platforms, not Free.